Rain jackets are about to run out, and store manager Fatima needs 100 more quickly. The best-rated vendor overall is cheap but slow, and she asks whether the usual ranking still decides.

In Anthropic's StockPilot workshop (repository anthropics/cwc-workshops), that depends on a flag set by another skill. The `supplier-selection` skill normally picks the supplier with the highest weighted score of price, lead time and reliability. If the `reorder-policy` skill has flagged the order as expedite, however, it tells Claude to ignore the score. Claude instead picks the supplier with the lowest `lead_time_days` whose `min_order_qty` is less than or equal to the target order quantity.

For Fatima's 100 units, a 3-day supplier with a minimum of 200 does not qualify. A 5-day supplier with a minimum of 50 does, and it wins if no other qualifying supplier is faster. Without the expedite flag, scoring applies.